**Q: The model ID I need has no constant in my version of ClaudeForFoundationModels. Am I stuck until the next release?**

No. In this beta Swift package you can construct a `ClaudeModel` yourself, giving it the ID and declaring what the model accepts:

```swift
let model = ClaudeModel(
  id: "claude-experimental-x",
  capabilities: .init(effortLevels: [.low, .high], structuredOutput: true)
)
ClaudeLanguageModel(name: model, auth: auth)
```

Here `auth` is your credential, and the example declares the `low` and `high` effort levels plus structured output. Make the declaration match the real model. The package uses capabilities to decide which request fields to send, and sending a field that a model rejects is a hard error.